Only the first cinema ever gets checked in a showtime finder, because its Java code grabs element zero of Claude's reply and assumes that it is the sole lookup. The developer wants something short that answers however many lookups arrive.

With the Anthropic Java SDK, one stream pipeline over a `BetaMessage` named `response` does this:

```java
List<BetaContentBlockParam> toolResults = response.content().stream()
    .flatMap(contentBlock -> contentBlock.toolUse().stream())
    .map(toolUseBlock -> BetaContentBlockParam.ofToolResult(BetaToolResultBlockParam.builder()
        .toolUseId(toolUseBlock.id())
        .contentAsJson(callTool(toolUseBlock))
        .build()))
    .toList();

private static Object callTool(BetaToolUseBlock toolUseBlock) {
    if (!"find_showtimes".equals(toolUseBlock.name())) {
        throw new IllegalArgumentException("Unknown tool: " + toolUseBlock.name());
    }
    FindShowtimes tool = toolUseBlock.input(FindShowtimes.class);
    return tool != null ? tool.execute() : "unknown";
}
```

The `flatMap` step keeps just the tool calls among the content blocks. The `map` step runs each call through `callTool`, the app's own dispatcher for its `FindShowtimes` class, and builds a result marked with that call's ID. The resulting list goes to `addUserMessageOfContentBlockParams(toolResults)` on the beta request builder.